Seconds after giving a customer's workspace its own storage, a podcast show-notes generator sends an episode transcript to Claude and gets a 503 back. The developer wonders whether the storage was configured wrongly and needs to be torn down.

The company offers Enterprise Frontier Safeguards (EFS) to its customers on Claude Platform, and the error is `storage_not_ready`. Messages API requests can return this 503 error after a workspace gets a bucket. The fix is to wait a minute and try the request again.

One more step comes before the customer's episodes are routed through that workspace. The developer should verify the EFS setup first, and send real traffic only after that verification is done.